A site reliability engineer at an online bookstore is wiring monitoring for the company's Claude Console organization. He assumes a harmless connectivity check can run with the usual API key, and only creation needs stronger credentials.

The test call counts too. These Admin API requests for OpenTelemetry destinations affect how the organization is monitored, so they are sensitive actions. Paths follow `https://api.anthropic.com/v1/organizations`:

```
POST   /telemetry_destinations                                              # add
POST   /telemetry_destinations/{destination_id}                             # change
DELETE /telemetry_destinations/{destination_id}                             # delete
POST   /telemetry_destinations/{destination_id}/workspaces/{workspace_id}   # add a workspace
DELETE /telemetry_destinations/{destination_id}/workspaces/{workspace_id}   # remove a workspace
POST   /telemetry_destinations/{destination_id}/test                        # test
```

Sensitive actions should go out with a short-lived access token that has the `org:admin` scope, and by default no API key can perform them. His setup script should use that token from the first add through the final test, including the steps that choose which workspaces the destination covers.